Estimating a long Claude API agent run by multiplying the price of an early turn by the number of turns gives a figure that is too low. Later turns cost more than early ones, because every request repeats the whole growing conversation. With both the number of requests and their size rising together, the total follows a roughly square relationship: task cost scales with approximately the turn count squared.